For certain Claude Tag Bundles, claude.ai is the only place to make a change. A Claude Enterprise organization that automates which GitHub repositories Claude can use from Slack should therefore plan for some manual editing, since its pipeline may not be able to update each Bundle that it owns. The exceptions are the Bundles that the Claude Tag API, which is in beta, can't change.